Beta is the current status of the Admin API for project tags, and its beta header is `ce-project-tags-2026-10-09`. The feature classifies Claude Enterprise usage and cost through labels that an organization puts on claude.ai projects, such as `cost_code` set to `CC-4410`. It is offered to eligible Claude Enterprise organizations. To learn whether yours qualifies, read "Track spend by cost code with project tags" in the Claude Help Center.